A dental lab's case-tracking assistant connects through a Docker Compose host, and its developer has just received a replacement credential. The only copy of the current one is the file on that host.

That must change first. Storing a new connect token for a Claude Enterprise MCP tunnel replaces the stored one, so the secrets manager has to hold the old token beforehand and keep it until it's revoked. Then, from the deployment directory, this writes the new token to `data/connect-token`:

```bash
(
  sudo -v && printf 'Connect token: ' && read -rs TOKEN; echo
  [ -n "$TOKEN" ] && printf %s "$TOKEN" |
    sudo install -m 0400 -o 65532 -g 65532 /dev/stdin data/connect-token &&
    sudo ls -l data/connect-token
)
```

A successful listing shows the current time and a size above zero. The saved old token matters if the second tunnel client fails: the same command can store it again, since the old client reads the stored token if it restarts.